**When a lost refresh token halts billing for a customer**

Losing one refresh token can leave a Linked billing customer unbillable until they link again, and halting refreshes (by clearing the default workspace or switching off **Offline access**, for example) can make every customer's requests fail as access tokens expire. An app on the Claude Platform OAuth Beta Service accepts these risks in exchange for a safeguard: nothing but a customer's own access token bills them, so a bug that names the wrong user profile can't charge someone else. The option is meant for when all customers' requests already use their own tokens, and it consists of turning off operator-only authentication.